**Asking for a connector without permission to enable one**

A member of a Claude Team plan who lacks permission to enable connectors (MCP servers for apps and services) finds no connect action on listings in the Connectors Directory. The member can instead ask the organization's Owners for a connector, and Claude reports the result on the member's next visit to the directory. The control for asking is the **Request** button on each listing, which reads **Requested** for as long as the request stays pending.